A developer connecting a game studio's build-status MCP server to Claude is asked which process actually makes the network connection out of the office. A colleague guesses it is some kind of Claude agent installed on the host.

In MCP tunnels on Claude Platform, a research preview feature, that process is cloudflared, Cloudflare's open-source tunnel connector. It has no relation to a Managed Agent. It initiates the outbound-only connections from the studio's network to the tunnel edge, the Cloudflare servers on the far side. It then carries encrypted traffic between the edge and the proxy, Anthropic's routing container.

When a request arrives over the open connection, cloudflared hands it to the proxy on `localhost:8080`, and the proxy forwards it to the build-status server.